**Q: My repo has a `.mcp.json`, so the cloud threads in my Claude project should already have those MCP tools, right?**

No. Cloud threads, the cloud sessions Claude starts for tasks in a project, don't load MCP servers from a repository's `.mcp.json`. They also lack MCP servers installed only on your machine.

Their MCP tools come from the connectors on your claude.ai account. A connector is an MCP server that you connect once at claude.ai/customize/connectors. If a task needs tools from a particular server, connect it there rather than editing the repository file. This applies to Projects, which are in public beta on Pro, Max, Ultra, Team, and Enterprise plans.